**Testing a global entry point in Claude**

A global entry point, the mark on a connector's tool that lets Claude list an MCP App on the Artifacts page, can be tested in two steps. First, refresh the tools list for the connector. Second, open the Artifacts page (claude.ai/artifacts) in Claude on the web. If Claude has listed the app, it appears either as its own tile or in the page's **New** menu. If it's missing, check the conditions for showing an app.